**Q: What does the request look like to get P1 incidents POSTed to my endpoint from an MCP server?**

This is a webhook subscription in the Model Context Protocol (MCP) Events extension (SEP-3415, created 2026-10-05, status Final), assuming that the server offers an `incident.created` event type with webhook delivery:

```json
{
  "jsonrpc": "2.0",
  "method": "events/subscribe",
  "id": 2,
  "params": {
    "name": "incident.created",
    "arguments": { "severity": "P1" },
    "delivery": {
      "mode": "webhook",
      "url": "https://proxy.example.com/hooks/client123",
      "secret": "whsec_<base64-of-24-to-64-random-bytes>"
    },
    "cursor": null,
    "maxAgeMs": 300000,
    "ttlMs": 3600000
  }
}
```

`name` and `arguments` select the events, and `delivery` says where to POST them and which secret signs them. A `cursor` of `null` means "start from now". `ttlMs` is the lifetime you suggest, in milliseconds. Omitting it means the server default, and `null` requests no expiry. The server's grant comes back as `refreshBefore`.